Priyanka maintains a script that asks Claude on Amazon Bedrock for short quiz questions. Her prompt tells Claude to write "END" after the question, and her code then hunts for that word and throws away everything from it onward.

Stop sequences do that job during generation. A stop sequence is a string that forces Claude to end its response immediately. As the Claude with Amazon Bedrock course on Claude Academy describes it, you provide a list of strings, and as soon as Claude generates any of them, it stops and returns whatever it has generated so far. The matched string is not included in the response. If Priyanka passes a list containing "END" in the `stopSequences` field of `inferenceConfig`, the reply ends just before that word, and she has no marker left to remove.